Backing out of a restore is possible for self-hosted Claude Managed Agents on Docker Compose as long as the databases haven't been swapped. Up to that point the backup has gone only into the second database, whose name ends in `_restored`, and the new release can be started again. Shut things down from the old Compose directory with `docker compose down`, switch to the new Compose directory, and run `docker compose up --build -d`.